The end-to-end trial run is the first step of auditing an eval for a Claude API application. Before any deeper review, the eval is run once from start to finish on a handful of cases. Finding a recent results file is an acceptable alternative. The step exists because a surprising number of discussions about eval quality turn out to concern code that does not currently run.